Thirteen points below its own English baseline, at 87.0%, is the weakest result Claude Haiku 5.5 has in Anthropic's zero-shot Global-MMLU table, compared with 94.0% for Swahili. The same language is last for Claude Sonnet 5.6 (95.0%, Swahili 97.7%), Claude Opus 5.6 (97.2%, Swahili 98.4%) and Claude Fable 5.2 (98.5%, Swahili 99.2%). That language is Yoruba. Each figure is a percentage of the model's English score, so none of them ranks one model against another.